Key trouble shows up in two ways when calling the Claude Tag API (beta, Claude Enterprise only). The wrong kind of key, missing scopes, or a change your organization isn't able to make leads to an access error, which is `403` with an error code to look up. No key at all, or one that the API can't recognize, leads to `401`. The remedy for the second is an Enterprise Admin API key placed in the `x-api-key` header.